Ending a support reply with a question invites the customer to continue, and Anthropic's Acme Insurance prompt for the Claude API models that habit four times. After giving business hours, the sample assistant asks "How else can I assist you today?" After declining commercial insurance, it asks whether the customer wants to know more about the products Acme does sell. The replies on car coverage and electric car coverage each offer further details. All four answer first and ask second, and they are the first four dialogues in the Python constant `EXAMPLES`.